Including women and members of minority groups is worded as a requirement ("must"), and the governing document is the NIH Policy on Inclusion of Women and Minorities as Participants In Research Involving Human Subjects. Protocol writers meet this rule under Inclusion Criteria (Section 5.1) in the NIH/FDA template for Phase 2 and 3 trial protocols, which the clinical-trial-protocol skill in the anthropics/healthcare repository bundles.